A game localization studio keeps two copies of self-hosted Claude Managed Agents: staging on Docker Compose and production on Kubernetes. Translation jobs, in which one agent scripts a large batch of agents to handle dialogue files, keep both near full. The developer wants one procedure for adding CPU and memory to both.

She needs two. These jobs are dynamic workflows, a beta feature, and the place to size a server for them depends on the deployment. In production, the numbers go in the server values file, as `requests.cpu` and `limits.memory` under `server.resources`. In staging, on Docker Compose, she sizes the host machine itself.

The target is the same in both: 4 vCPUs and 8 GiB of memory per server, plus 1 GiB with the Files API, when runs often approach 128 concurrent workflow agents (the limit with the default `scheduler.max_concurrent_turns`).